Write access in a Claude Tag Bundle can extend to repositories that nobody listed by name. One entry form stands for all repositories that the GitHub App reaches in a GitHub organization, including ones that it starts to reach after the entry was added. An administrator reviewing a Bundle in the beta Claude Tag API (Claude Enterprise organizations only) can recognize this form by its asterisk: it's written `owner/*`, where `owner` is the GitHub organization, and only the write access list takes it.